**Is cost reporting still daily only? I'd love hourly spend, but the old cost report never gave me that.**

Hourly cost is available in the Usage and Cost Analytics API (beta). Its cost endpoint, `/v1/organizations/analytics/cost`, accepts `1h` and `1m` buckets as well as daily ones, and it takes every filter.

Watch the parameter name. The legacy Usage and Cost API called it `bucket_width` and defaulted to `1d`. The Analytics API calls it `time_bucket_width` and gives it no default. Pass `time_bucket_width=1h` for hourly rows, or `time_bucket_width=1d` to keep the daily rows you had before. If you omit it, you get totals for the whole range. `ending_at` is required whenever `time_bucket_width` is set.